A museum's web developer, Tomás, wants a live curator talk to appear in a box beside the exhibit photos, with the photos still visible. His first attempt covered the whole page with the meeting.

He had used Client View of the Zoom Meeting SDK for Web. As the zoom-meeting-sdk-web skill in the partner-built Zoom plugin describes it, Client View is a full-page takeover driven by `ZoomMtg`, a global singleton object with a callback-style API. Component View is the alternative: it can be embedded in any container, uses Promises, and works through an instance that the developer creates.

```javascript
import ZoomMtgEmbedded from '@zoom/meetingsdk/embedded';

const client = ZoomMtgEmbedded.createClient();
await client.init({
  zoomAppRoot: document.getElementById('meetingSDKElement'),
});
```

The element passed as `zoomAppRoot` is the container that holds the meeting, so Tomás can place it next to the gallery.